**Checks before pasting a tunnel repair command**

An install named something other than `mcp-tunnel` needs its own name substituted in every Claude Enterprise MCP tunnel repair step and command, including those in linked procedures. Docker Compose users should be in the install's deployment directory, and Helm users should expect `values.yaml`. If you deploy with Argo CD or `kubectl apply` (Kustomize counts) and a step offers nothing for your tool, use the Helm version. These are the default rules, and an individual step can override them.